**Q: I came across a Zoom folder while browsing Anthropic's knowledge-work-plugins repo. What is it, and will it help when my video calls break?**

That folder holds the Zoom plugin, a partner-built Claude plugin in the anthropics/knowledge-work-plugins GitHub repository. Its purpose is planning, building and debugging Zoom integrations. For broken video sessions, look at its video-sdk skill, which includes a troubleshooting reference at `partner-built/zoom-plugin/skills/video-sdk/references/troubleshooting.md`. The reference covers common Zoom Video SDK issues and solutions across all platforms. Its tables pair each problem with a possible cause and a solution, in four groups: failed session joins, no video, no audio, and web-specific issues. It ends with steps for getting support from Zoom.